All that the owner of a library's catalogue help desk knows about her Claude API traffic is a total request count for the period. She has no token usage logs and no per-request timestamps, and she wants a rough idea of how often a shared prompt prefix would be read from the prompt cache.

With only aggregate volume, the hit rate can be approximated by treating requests as Poisson arrivals: hit rate ~ `1 - e^(-lambda·TTL)`. Here lambda is requests per second and TTL is the lifetime of a cache entry, expressed in seconds to match.

```python
import math

def approx_hit_rate(requests_per_second, ttl_seconds):
    return 1 - math.exp(-requests_per_second * ttl_seconds)
```

This is an approximation, and it still beats comparing the average gap between requests to the TTL. If timestamps become available, she can instead sort them and count gaps <= TTL.